**Benefits claimed for a Bash prompt hook**

A prompt hook for Bash validation has an LLM judge each command against written criteria, in place of a script that matches strings. The plugin-dev hook migration guide for Claude Code plugins lists six benefits for it. By the guide's account, the hook catches all variations and patterns, understands intent and not just literal strings, needs no script file, is easy to extend with new criteria, makes context-aware decisions and gives a natural language explanation when it denies a command.